**Timeout for methods added in `engine.create`**

`engine.create` is a hook in which a Claude Code mod can add methods that other mods call. A call to a method that another mod added this way has a timeout of at least 10 seconds. Async generator methods are excluded from this timeout. A call that times out rejects with a reason ending `did not answer within <n>ms`, where `<n>` is the limit.